**Q: We want Code Review to skip PR Steward's pushes in most repos but keep reviewing them in one. Is the setting organization-wide only?**

It exists at both levels. With Code Review and PR Steward both on, go to **Organization settings > Claude Ship** and look for the **Skip reviews of Steward's own pushes** switch. The organization's copy is under the **Steward** switch. A repository's copy appears when you click **Edit** beside that repository.

The choice for a repository overrides the organization's setting, so you can turn the switch on for the organization and turn it off for your one exception.

Skipped commits can merge unreviewed, since a required **Claude Code Review** check still passes. Require an approval after each push with branch rules before turning the switch on.